Looking up or updating a company, contact or asset in crypto accounting records is possible from Claude with the Breezing connector's tools. Four list tools cover these areas and active issues: `companies_list`, `contacts_list`, `assets_list` and `active_issues_list`. The update tools are `company_update`, `contacts_update` and `assets_update`. Breezing's Claude marketplace listing also shows `company_get`, `contacts_get`, `contacts_create` and `active_issues_refresh`.